**An `slws_` identifier for the workspace level of a setting**

Identifiers that begin with `slws_` name a workspace in the Anthropic Terraform provider's Claude Tag schema, whereas Slack's own workspace identifiers begin with `T`. One of them appears where the `anthropic_beta_claude_tag_slack_channels` data source describes the workspace level as an origin for a channel's `environment_id` or `guest_policy`. It is returned in the read-only string `slack_workspace_id`, which sits inside the `slack_workspace` member of `items.sources.environment_id` and of `items.sources.guest_policy`.

```
items.sources.environment_id
  slack_workspace
    slack_workspace_id   (String, read-only)  starts with slws_
```